**Beyond meetings, chat and phone, does the Zoom plugin's REST API skill document the more specialized Zoom products? I work on Contact Center and room connectors.**

Both have reference files. In the partner-built Zoom plugin (anthropics/knowledge-work-plugins), the `build-zoom-rest-api-app` skill lists them under Additional API Domains: `references/contact-center.md` for Contact Center and `references/crc.md` for Cloud Room Connector.

The same group includes Events, Scheduler, Tasks, Whiteboard, video management, Video SDK REST APIs, Marketplace app management, and commerce and billing. It also has files for quality management, workforce management, healthcare, auto dialer, number management, Revenue Accelerator, Virtual Agent, Cobrowse SDK and Clips.